**Keeping a lasting reference to an RBAC Role**

A reference to an RBAC (role-based access control) Role that has to stay valid over time should store the role's `id` rather than its name. The reason lies in how built-in roles are named: the name is Anthropic's label for the access that the role grants, and Anthropic may change it. In the Anthropic Terraform provider, currently in public beta, the `anthropic_beta_rbac_roles` data source exposes this changeable name as `display_name`, next to `id`, on each entry of `items`.